**MCP connector: pin tool lists for preserved thinking**

The MCP connector brings one extra step for applications that call a Claude model with preserved thinking, such as Claude Mythos 5.2. The append-only habits (assistant turns returned exactly, `system` and `tools` built once, updates added at the end) are required but aren't sufficient in this setup. The code must also pin the tool list of each MCP server. Only with both in place, and with nothing rewriting requests on the way, does the application have nothing to change for the prefix check on thinking blocks.